**Q: If Claude runs a script through the browser use tool, what result does it get? Whatever the script logs?**

It gets the value of the script's last expression, returned as text. The `javascript_exec` member of the Claude API's browser use tool takes JavaScript in `text` and your application runs it in the page context, in the active tab unless `tab_id` says otherwise. Console output is a separate matter, handled by the optional `read_console` member. Scripting is disabled by default and needs an explicit setting:

```json
{
  "type": "browser_toolset_20260801",
  "configs": { "javascript_exec": { "enabled": true } }
}
```

Leave it off unless you need it, because any page on the open web can contain text written to manipulate Claude.